The Zoho Desk MCP connector, listed on the Claude marketplace, works with four kinds of customer support data: tickets, contacts, accounts, and support activities. According to its listing, the connector can both retrieve these records and manage them. An AI assistant using it interacts with this data through natural language, which is the connector's stated purpose.